Three teams at a map publisher run label-placement agents, one each in Python, TypeScript and Go. A platform engineer is writing a shared checklist of the dependency versions that their sandbox images need in order to work with only a per-session credential.

In Claude Managed Agents (beta), an SDK worker in a self-hosted sandbox can authenticate with nothing but the work item's secret, which Anthropic issues for that session. No environment key has to be present, provided the SDK is new enough. The checklist needs these versions or later:

- Go SDK 1.72.0
- Python SDK 1.5.0
- TypeScript SDK 0.125.0

An image with an older SDK fails visibly: the worker exits with an error and runs no tool calls. That error names the environment key, but upgrading the SDK is the fix. The key gives access to every session in the environment and stays out of the sandbox.